A board member reviewing a proposal for an AI-assisted rebuild wants one finished example with dates and a cost comparison, not a pilot. LG CNS, the IT services arm of LG Group, has one. Using Claude Code, it rebuilt a Korean construction company's 20-year-old project management system as a multi-billion-won, next-generation project. Delivery took seven months, between November 2025 and June 2026, and the system went live in June 2026. The cost came to roughly 50% of a conventional rebuild. The comparison is meaningful because of the starting position: Anthropic's case study says conventional delivery would have needed at least twice the available time and money, and that without a different approach the project was not going to start.